**Q: Claude used to jump into our Slack channel on its own, and then it stopped without saying anything. Nobody touched the settings. What happened?**

It may have stopped reading the channel. Under **Respond automatically**, the default option of the **How Claude participates** setting, Claude Tag can stop reading top-level messages and threads it isn't part of, unless the channel is attached to on-call. Two things can cause this. One is volume: Claude counts the messages posted since it last posted there and can stop when the count gets high enough. The other is inactivity, meaning that Claude hasn't posted or been @-mentioned in the channel for a while. Claude posts no notice when it stops. Mention `@Claude` to get its attention again.